A misspelled name or an outdated sign-in address in Claude for Government is a matter for the team that operates your agency's identity provider or directory. That directory is where both details originate, and you cannot edit them on the Account tab. To see which address Claude for Government currently uses for your sign-in, open that tab and read the field labeled Email.